Capacity plans go stale fast, which is the reason for a monthly review. Nobody is fully available for project work, so meetings, support and business-as-usual (BAU) tasks need counting alongside projects. Booking people to 100% leaves nothing for surprises, so 80% utilization is the target. This advice comes from the `/capacity-plan` skill in the Operations plugin of Anthropic's knowledge-work-plugins repository.